**Design note: localized search over regional sites**

*Context.* Our Claude Managed Agents research agent should return results suited to US West Coast users and search a fixed set of sites, one with a non-Latin domain name and one where only the blog interests us.

*Localization.* We set `user_location` on the `web_search` entry of the agent toolset. It has no role on `web_fetch`. The object has the same fields as the Messages API `user_location` parameter. In the Python SDK the entry reads:

```python
{
    "name": "web_search",
    "allowed_domains": ["docs.example.com", "arxiv.org"],
    "user_location": {
        "type": "approximate",
        "country": "US",
        "timezone": "America/Los_Angeles",
    },
}
```

*Domain spelling.* Items in `allowed_domains` are plain hostnames for a registrable domain or one of its subdomains. Permitted characters are ASCII letters, digits, hyphens, underscores and dots, and one trailing `/` is ignored. The non-Latin site therefore has to be added in `xn--` (Punycode) form.

*The blog.* `web_search` would accept a path suffix such as `example.com/blog`, as long as it avoids spaces, `?`, `#` and the characters `$ , | ^ !`. We decided to list the hostname alone. The search provider matches suffixes as URL patterns, which gives no strict host rule, and plain hostnames are the recommended form.

*Rejections to handle.* Agent create and update can refuse three provider-dependent values. These are an allowed domain that Anthropic's crawler may not access, a `timezone` that is not a valid IANA name, and an unsupported country, whose message ends in `user_location.country: not a country the search provider supports`. Our deployment script prints the message so that whoever adds a region or site can correct the value.